**Routing guide: whom to ask when a Claude limit is too low on Google Cloud**

Follow these three steps for Claude Models on Google Cloud (Anthropic managed).

**Step 1. Identify what is holding you back.**

- *Rate limits* are managed by Anthropic.
- *Ramp limits* apply as well. They cap how quickly your Anthropic organization's token usage on a model can grow.
- *The monthly spend cap* comes with the Start, Build, and Scale usage tiers. Reaching it pauses API usage until the next month. Requesting higher limits is the way to raise the cap or regain access earlier. The pause can arrive late, because recent usage can take a few hours to count, and requests that succeed past the cap are billed.

**Step 2. Check whether the form is available.** Does your organization have any of these?

- HIPAA readiness enabled
- A zero data retention (ZDR) arrangement
- Customer-managed encryption keys (CMEK) turned on

If so, the **Request higher limits** form on the Claude Console's **Rate limits** page isn't usable. The page offers **Contact sales**, or sending the request produces an error. Go to your Anthropic account representative or to https://claude.com/contact-sales.

If none apply, you can use the form, and the representative and sales routes remain open to you too.

**Step 3. When using the form, put each request where it belongs.** Ask for a higher monthly spend cap in the text of **What are you building, and why do you need higher limits?**. The same field carries your use case, your reason, and separate token numbers for any model that needs them. **Expected monthly spend** accepts a whole number of US dollars. The numbers on the form can be rough estimates.